A Microsoft Foundry deployment hosted on Azure is a special case for how Claude Code handles an MCP (Model Context Protocol) server that is still connecting. Claude starts on the tool-search path there, not with the `WaitForMcpServers` tool, because Claude Code discovers the deployment's server-side rejection only from the API. Once Claude Code has switched that deployment to upfront loading, the tools of a server that finishes connecting become available on Claude's next request.